**Quick one: threaded turn produced zero finished blocks, and the user cancelled before I resumed. What goes in my saved history?**

An `assistant` message whose `content` is empty. On a Claude API message thread that uses Resumable Messages (beta), a turn that ends with no complete block and never gets resumed still keeps its place in your copy of the conversation, so don't delete or skip that message.

The rule applies when both conditions hold: nothing in the turn was complete, and you chose not to resume it. It concerns the local copy that your application maintains next to the thread. You keep that copy because the thread's server storage expires long before the resumption token does.